An advertiser who wants performance metrics for the last 30 days of Google Ads activity, with strategic recommendations attached, can get them from one slash command:

```
/campaign-performance google_ads last 30 days
```

Google Ads is only the example here, since the command covers any platform the user has connected. It belongs to Adspirer Ads Agent, a plugin in the Claude marketplace that manages Google Ads, Meta Ads, TikTok Ads and LinkedIn Ads campaigns.